The `type` field of a `configs` entry (a per-tool override in the Claude Managed Agents toolset `agent_toolset_20260401`) carries the same value as the entry's `name`. Requests may omit it, since the server infers it. Responses always include it. An override sent as `{ "name": "web_search", "enabled": false }` is valid without `type`, and the entry returned by the API has `type` set to `"web_search"`.